A developer debugging a contract review wants to try a single server operation from her terminal. Her input includes a clause full of apostrophes and quotation marks, and the shell keeps mangling it.

The Contract Reasoning server in Anthropic's experimental Claude for Healthcare plugin handles this through its entry point, `src/index.mjs` under `servers/documents/`. Invoked bare, with no arguments, it speaks MCP over stdio. Given a tool name and JSON, it runs one tool call as a CLI:

```
src/index.mjs <tool> '<json>'
```

For her clause, she passes `-` in place of the JSON. The form `<tool> -` reads the JSON from stdin, supplied with a heredoc, so document text needs no shell escaping:

```
src/index.mjs <tool> - <<'EOF'
<json>
EOF
```